Hand-written code that hunts for stale reasoning blocks has become the most fragile part of a dental lab's order-entry agent. The agent uses Claude's computer use tool on a model with preserved thinking, can't use compaction, and prunes old screenshots, which invalidates later thinking blocks.

The Claude API can drop those blocks itself. Three things go on the request: the beta header `thinking-binding-controls-2026-08-01`, `thinking.type` set to `"adaptive"`, and `thinking.block_binding.prefix_mismatch_behavior` set to `"drop_block"`.

```json
{
  "thinking": {
    "type": "adaptive",
    "block_binding": {
      "prefix_mismatch_behavior": "drop_block"
    }
  }
}
```

Sending these once isn't enough. They belong on the first pruned request and on every request after it. The `"drop_block"` value doesn't work when `thinking.type` is `"disabled"` or `"between_tools"`. Claude carries on without the dropped reasoning, which can cost more output tokens.